**Our old billing person left and I removed her Billing role in the Claude Console. The billing email switches over automatically now, right?**

No, it doesn't. Removing an Admin or Billing role in the Claude Console does not automatically update the billing email in Anthropic's payment processor. If her address was the billing email on file, taking away her role left it unchanged.

To modify the primary billing email address, or to add additional billing contact emails, contact Anthropic's Support Team. Instructions for reaching them are at https://support.claude.com/en/articles/9015913-how-to-get-support. The same applies when you remove someone's Admin role, so check the billing email whenever a person in either role leaves.